Ten minutes before a meeting, a nonprofit treasurer named Gus needs a budget spreadsheet that used to sit in the corner of his desktop. Claude organized that desktop earlier in a Claude Desktop task, and now he is clicking through the new folders one at a time, only half sure of the file's name.

The faster route is to go back to that task and ask. Claude remembers what it moved and where, so continuing the same conversation lets Gus locate a file in the new structure. An approximate name is fine to offer: "Where did that budget spreadsheet end up? I think it was called Q3_budget or something like that." The same kind of follow-up works for any other file he is hunting for after the cleanup.